**A 400 error after upgrading the executor but not its advisor**

An application moves its main model to Claude Mythos 5.2 and leaves Claude Mythos 5.1 configured in the beta advisor tool. The Claude API rejects the request with a 400 error. A Claude Fable 5.2 executor paired with Claude Fable 5.1 fails the same way, because an advisor must be at least as capable as its executor. Either 5.2 executor takes either 5.2 model as advisor, so the advisor's `model` should become `claude-mythos-5-2` or `claude-fable-5-2`.